**Q: Our agent was already saved, then ops tightened the web settings on our self-hosted Claude Managed Agents server. I thought validation happened only at save time, so why does starting a session now return 400?**

Saving is one of two checkpoints. The server compares an agent's web tools with its own `web_tools` settings when you save the agent and again when you start a session with it. As long as the two disagree, both requests return a `400` error.

Either side can change. You can edit the agent so that it fits the server's current `web_tools` settings, or ops can adjust those settings to fit the agent. Read the end of the error message first, because it tells you which cause applies.